# Three SSH Keys in Claude Desktop Compared

When a codebase sits on a cloud VM, in a dev container, or on a server with specific hardware or dependencies, a developer can open an SSH session: Claude Code executes on that machine and the Claude Desktop app acts as the front end. Three managed settings with similar names govern these sessions, and each answers a different question.

**Which connections should users find ready?** That is the job of `sshConfigs`. Its pre-configured connections appear in the environment selector. They can't be deleted by users, who may change only their own **Worktree folder**.

**What if the host is determined by a command?** Use `sshHostCommands`, which adds connections that obtain their host that way and leaves users' own connections in place. Its conditions are narrower:

- The user is signed in with a Claude account.
- macOS and Linux run Claude Desktop v3.6556.0 or later.
- Windows runs v4.16336.0 or later and connects through the OpenSSH client.
- The key is in the computer's managed settings file or MDM (device management) policy, since Desktop ignores it in server-managed settings.

**Which machines are permitted?** `sshHostAllowlist` restricts where the other two provide. An SSH session can go only to a host whose resolved hostname matches a pattern on the list. The key counts only in managed settings. Where server-managed settings are in use, the same list goes both there and in the managed settings on the computer.